Before you switch on an extra browser operation for Claude, check two things about your driver class. Does it implement that operation, which the SDK calls a member? If not, does it override `execute`? Answering no to both means that turning the member on is a configuration error. The rule belongs to the beta browser toolset in the Anthropic Python and TypeScript SDKs, and it applies to the driver's per-member settings option, `configs`.